Before an AI agent can send or receive mail, it needs an inbox, and it may later need to look that inbox up, change it or remove it. In Claude these steps map to five tool calls: `create_inbox` to set one up, `list_inboxes` and `get_inbox` to see what exists, `update_inbox` to modify one and `delete_inbox` to delete it. These tools belong to the AgentMail connector.